# How to move the repository reviewer from notebook to schedule

The Claude Cookbook's scheduled repository reviewer is developed in a notebook on the Claude Agent SDK for Python. These steps cover what matters when it starts running from cron.

**1. Deploy the companion script.** The notebook's runner also ships as `scheduled_review.py`. That file is the one to put on the schedule. Run the deployment under a user whose file access is limited to what the review needs, since reads still follow that user's access.

**2. Keep the host's configuration out.** Leave these two `ClaudeAgentOptions` arguments in place:

```python
strict_mcp_config=True,
setting_sources=[],
```

The first stops MCP servers set up on the machine or account from attaching to the session. The second makes the cron box and a laptop behave alike, and it also excludes the reviewed repository's own `.claude/settings.json` and `CLAUDE.md`.

**3. Protect the service directory.** This directory holds the env and session files. The options builder `review_options` adds a Read block only when `service_dir` is passed, and the notebook's calls leave it unset:

```python
if service_dir is not None:
    options.disallowed_tools = [f"Read(/{service_dir}/**)"]
```

The `PreToolUse` hook that confines reads to the repository denies these reads already, so the rule is a second layer that works independently.

**4. Carry the session forward.** Use `None` for the first, cold run and the persisted session id for each follow-up:

```python
resume=resume_session_id,
max_budget_usd=FOLLOW_UP_BUDGET_USD if resume_session_id else FIRST_RUN_BUDGET_USD,
```

The presence of an id also chooses the spend cap. In the recipe, `FIRST_RUN_BUDGET_USD` is `0.25` and `FOLLOW_UP_BUDGET_USD` is `0.20`.